Names and email addresses received through Sign in with Claude (beta) can't be kept indefinitely. Deletion is due within 30 days after the person's account with you closes or at their request, with an exception where law obliges you to retain the information. You also need a privacy policy covering it, shown together with your own terms ahead of account creation. This information is called Sign-In Data, and the requirements come from Section 2 of Anthropic's Linked Identity Terms.